"Processes Excel files and generates reports" states what a Skill does, which is half of what Claude should be told; the other half is when to use the Skill. Both belong in one piece of text that cannot be left blank, cannot run past 1,024 characters, and cannot include XML tags. That text is the value of `description`, one of the two required fields in the YAML frontmatter of an Agent Skill's `SKILL.md` file.